# Questions and answers on math-olympiad's tier defaults

The math-olympiad skill is a Claude Code plugin for competition math with adversarial verification. These answers draw on its file `model_tier_defaults.md`, which sets parameters for Haiku, Sonnet and Opus without specifying model versions.

**Does the strongest tier run the most solvers?**
No. Opus runs 4 solvers in parallel, Sonnet runs 6, and Haiku runs 12. The file gives Haiku the wide fan because it regards each individual Haiku solve as weaker, so a wider net is needed.

**Where does Opus's capability go instead?**
It goes into 12 dedicated pattern passes during verification, one for each of the skill's adversarial check patterns. The file says Opus can carry out the deep patterns requiring real mathematical judgment, naming #19 (base-vs-derived) and #22 (mean-first). It contrasts the instruction "be skeptical" with "check THIS specific thing."

**Is the pigeonhole exit a way to save money?**
The file says it is not. The exit stops verifier voting when the outcome is decided, and every tier keeps it. Its justification rests on the condition `inflight >= confirm_needed + refute_needed - 1`. After that condition is met, the remaining votes carry no information regardless of how they land, so launching them adds only latency.

**Which settings apply if the orchestrating session can't tell what model it is?**
The Sonnet configuration is the default in that case.

**Can the session find out?**
A heuristic is suggested. The model is asked to self-identify in its first response, and the output is matched against `haiku`, `sonnet` or `opus`.